# Design note: two separate gates on subagent MCP servers in Claude Code

A Claude Code subagent can declare MCP servers in the `mcpServers` field of its definition, either inline or by the name of a configured server. Two sets of rules decide whether such a server loads, and each has its own exceptions.

**Gate one: MCP restrictions.** The restrictions that apply to the main session extend to servers in subagent frontmatter. They are `--strict-mcp-config`, `--bare`, enterprise managed MCP configuration, and the `allowedMcpServers` and `deniedMcpServers` policies. A blocked server is skipped, and a warning lists the blocked servers by name.

Restrictions from managed settings reach every subagent, however it was defined. `--strict-mcp-config` has an exception: servers passed inline through `--agents` or the SDK `agents` option aren't filtered by it, because the caller supplied them explicitly.

**Gate two: folder trust.** Since v2.1.238, inline servers in agent files from a project's `.claude/agents/` or an `--add-dir` directory's `.claude/agents/` wait until the user trusts the file's folder. For an `--add-dir` directory outside the trusted workspace's repository, that means a separate trust entry, since workspace trust doesn't carry over to its agent files.

This gate doesn't apply to a name referencing an already-configured server. It also doesn't apply to inline servers in agents from `~/.claude/agents/`, agents passed with `--agents` or the SDK `agents` option, or agents supplied by managed settings.

**Combined case.** An inline server passed with `--agents` needs no folder trust and isn't filtered by `--strict-mcp-config`, yet managed-settings restrictions still apply to it.